A brewery's head of quality wrote her own fermentation-log helper for Claude. While she is on leave, a developer finds a typo in it, tries to push a corrected build from a script, and receives `403`.

The helper is a member-owned plugin: its `owner.type` is `user`, so it lives in her personal marketplace (a container of plugins). For such plugins, the Claude Enterprise Plugins API returns `403` both for uploading a version and for choosing the served version, which is the one members receive.

The developer can still read the plugin's details and download its files with `GET /v1/organizations/plugins/{plugin_id}/versions/{version}/content`. Deleting it works only if the marketplace's source is `manual`, meaning its plugins are uploaded rather than synchronized from Git. The served version and the shares that say who can use the plugin are set only by the owner, in claude.ai, so the correction has to go through her.